**My Claude Managed Agents session emits an MCP tool event and then nothing else happens. No error, no result. How can I tell whether it's waiting on me?**

Look at `evaluated_permission` on that event. When an `agent.mcp_tool_use` or `agent.tool_use` event has the value `"ask"`, the call is paused until your client decides. In a TypeScript loop over the beta session stream, the check is:

```typescript
case "agent.tool_use":
case "agent.mcp_tool_use":
  if (event.evaluated_permission === "ask") {
    // paused for your decision
  }
  break;
```

Two situations produce this pause: the tool is under the `always_ask` permission policy, or it is under `auto` and no determination was made. Either way, answer with a `user.tool_confirmation` event whose `result` is `"allow"` or `"deny"`, and choose `deny` when nobody is watching the run.